**Q: I was planning to alert off the `healthy` flag from `anthropic_beta_external_storages`. If it says `true`, the bucket is working right now, correct?**

No. `healthy` can stay `true` after the bucket stops working, so don't use it for monitoring. In the Anthropic Terraform provider's `anthropic_beta_external_storages` data source, this Boolean reports only whether the bucket passed its latest recorded check.

The flag appears in three of an item's status blocks: `status.active`, `status.available` and `status.draining`. Each of those blocks also exposes `last_checked_at`, a string in RFC 3339 format that says when the latest recorded check ran. Read together, the two attributes describe the result and time of a past check, not the bucket's present condition.